**Q: Which skill in Claude's TouchDesigner plugin handles audio or LFOs driving parameters?**

That is td-chop-family. In the TouchDesigner plugin listed in the Claude plugin marketplace, this skill builds chains of CHOPs, one of TouchDesigner's operator families. Its description gives four purposes for those chains: audio, LFOs, animation and data-driven control. Two situations call for it. One is creating CHOPs, and the other is driving parameters from CHOPs. Making a parameter follow an audio chain or an LFO falls under the second situation, while setting up the chain itself falls under the first.